**Replacing a two-call scratchpad in an escape-room tool**

An escape-room designer's tool calls Claude Opus 4.5 twice per puzzle. The first call produces rough working notes of limited length, and the second turns those notes into a clue sheet. The developer wants one call and still wants a say in how much reasoning happens.

Extended thinking on the Messages API does this. Its defining trait is a token budget that the developer sets on each request. Claude reasons against that budget and begins the answer afterward. In Python, the parameter looks like this:

```python
thinking={"type": "enabled", "budget_tokens": 8000}
```

Set `max_tokens` higher than the budget. Extended thinking is a legacy special case of thinking, needed only for earlier models that lack adaptive thinking. It is deprecated, and Claude 4.7 and later models reject it with a 400 error.